# Five misconceptions about the SDK computer toolset

These corrections concern `BetaAbstractComputerToolset20260801`, the beta class in Anthropic's Python and TypeScript SDKs that you subclass to write a driver, the code that operates a desktop for Claude's computer use tool.

**"`confirm` is always optional."** A driver implementing `type`, `key` or `hold_key` must receive this approval callback unless `configs` disables those tools. In TypeScript, ``confirm: (ctx) => askUser(`Allow the "${ctx.member}" tool?`)``, where `askUser` is your own prompt, consults a person ahead of every call. You then pass the driver as `tools: [desktop]` to `client.beta.messages.toolRunner`, loop with `for await`, and run `await desktop.close()` in `finally`. Read the computer toolset's safety steps before using any machine that isn't disposable.

**"Close the display, then call the parent."** The order is the opposite. An overriding `close()` starts with `super().close()` in Python or `await super.close()` in TypeScript, which ensures no call is still using the desktop, and releases its display connection afterward.

**"Tools without fields have no input type."** `screenshot`, `cursor_position`, `left_mouse_down` and `left_mouse_up` take no fields, yet types such as `BetaComputerScreenshotInput` exist. Import them, like all input types, from `anthropic.types.beta` or `@anthropic-ai/sdk/resources/beta`.

**"An out-of-bounds point should be clamped."** Moving it into range produces a click where Claude didn't choose one. Refuse it with `ToolError`, raised from `anthropic.tools` in Python or thrown from `@anthropic-ai/sdk/helpers/beta/toolsets` in TypeScript.

**"The SDK shrinks large screenshots."** It never reads or resizes an image. Scaling every screenshot and `zoom` image is the driver's job, because the Claude API rejects one over the model's limits and the run ends. When a long run puts more than 20 images in one request, each image faces a stricter limit.